A developer watching an agent work on a competition problem sees a Python check that has been running for two minutes. Should she let it continue or stop it?

Under the math-olympiad skill from anthropics/claude-plugins-official, it should already have been stopped. Deep mode, the skill's fallback in which one agent works without a deadline, carries a 60-second computation limit. The skill's view is that a computation running longer than 60 seconds is probably unbounded, so the instruction is to kill it and work symbolically.

A second bound applies to checking examples: small-case enumeration is limited to n≤10. The agent's overall time in deep mode is unlimited, but its local Bash or Python computations remain subject to these limits.